Renovations unfold over weeks, and repeating the chosen style, materials and budget each time a new question comes up is avoidable. Saving the style guide, the material selections and the budget decisions as project files means later questions to Claude need no full recap. The feature that holds those files and tracks quotes, decisions and progress along the way is a Project in Claude.